**I thought I had to create an API key before Anthropic's `ant` command-line tool could do anything. Is that the only way in?**

An API key is one option, but you can sign in through your browser instead:

```bash
ant auth login
```

The command opens a browser-based OAuth flow against the Claude Console. When you finish, the resulting credentials are stored locally on your machine, and the `ant` CLI uses them to call the Claude API. With the binary installed and that login complete, you can go straight to a request such as `ant messages create`, which calls the Messages API.